**Q: Our Claude Enterprise org is HIPAA-ready, and I still see "Chat" and "Chat + Claude Code" in the Members page. I thought every Enterprise customer got one seat type now. Were we set up wrong?**

Your setup is as intended. HIPAA-ready Claude Enterprise organizations are an exception to the current model: they are provisioned with two separate seat types, Chat and Chat + Claude Code.

They also aren't eligible for the single Enterprise seat billing model, the one in which usage-based plans use a single seat type covering the Claude web, desktop, and mobile apps along with Claude Code. Seeing both seat types under Organization settings > Members is therefore normal for a HIPAA-ready organization.